`content_types="files"` is the parameter that the slack-search skill uses for finding files in Slack. The skill, part of the partner-built Slack plugin in the GitHub repository anthropics/knowledge-work-plugins, pairs it with five type filters: `type:images`, `type:documents`, `type:pdfs`, `type:spreadsheets` and `type:canvases`, the last of which selects Slack Canvases. Its example combines the parameter, a type filter, a keyword and a date filter:

```
content_types="files" type:pdfs budget after:2025-01-01
```